The log string `refused some addresses` is one of two search terms for a risk detection email that was due but never arrived from a self-hosted Claude Managed Agents server. The other term is `risk detection email`. Search the server log for both, and send a test email as well. These steps apply when an email was actually due, meaning that a daily check found new high-risk sessions.